A user who would prefer to send files directly from a Claude chat can add recipients, either one or several, and include a title and message if wanted. WeTransfer then emails the transfer, sent from that user's own account. Email delivery of this kind is one of the functions of the WeTransfer plugin for Claude.